**Our finance team wants Claude Enterprise spend split by cost category. Can we label claude.ai projects from a script and then report on those labels?**

Yes, with project tags, which classify a Claude Enterprise organization's usage and cost. As of December 10, 2026, the Admin API manages them in beta. From your own systems you can list your tag keys, add values to a tag key's list, and set the tags on claude.ai projects.

Reporting happens in a different API. The Usage and Cost Analytics API can break down usage and cost by claude.ai project and by project tag. That breakdown is also in beta, and it is for Claude Enterprise organizations that have access to project tags.